**Is there any way to ask Claude questions about what's in our Signals electronic notebook in plain English?**

Yes. Revvity Signals AI is a listing in the Claude marketplace built for this. Its tagline is "Natural language access to Signals electronic notebook," and it works by connecting Claude.AI assistants to the Revvity Signals scientific intelligence platform. Once that connection is in place, you phrase requests in ordinary language and the assistant can draw on the Signals platform to answer them. The listing offers an "Add to Claude" option for setting it up.